After finishing a proof, a solver can still test it by plugging in small cases like n=3 and by finding a second proof, which verifies the first and is often shorter. A proved bound of ≤ N should be matched by an extremal case, and without one the bound might be loose. If fewer than all the hypotheses were needed, the true theorem is stronger. Anthropic's math-olympiad plugin gathers these four checks in the "Look Back" phase of its solver heuristics.